The `artifact_version_id` path parameter of the Compliance API's Download artifact content endpoint holds an artifact version ID in the form of a tagged ID. An example of such a tagged ID is `claude_artifact_version_abc123`. In the Claude API, this string fills the placeholder in `GET /v1/compliance/apps/artifacts/{artifact_version_id}/content`, which produces a request like the following:

```
GET /v1/compliance/apps/artifacts/claude_artifact_version_abc123/content
```